**Q: I've uploaded the Cookbook's Financial Modeling Suite skill for Claude. What would a good test prompt for it contain?**

The notebook "Building custom Skills for Claude" (October 15, 2025) tests it with a discounted cash flow (DCF) request for a sample company, TechCorp. The prompt supplies three years of historical financials, projections such as a 3% terminal growth rate, and market assumptions: WACC of 10%, a 25% tax rate, $200M of net debt and 100M shares outstanding.

It then asks for an Excel file with five parts:

1. Revenue projections
2. Free cash flow calculations
3. Terminal value
4. A bridge from enterprise value to equity value
5. A sensitivity table, with sensitivity run on WACC and terminal growth

The request pairs the custom skill with Anthropic's `xlsx` skill so that the workbook gets produced.